**The breaking change between Foundry SDK 0.6.0 and 1.0.0**

Anyone upgrading Anthropic's TypeScript Foundry SDK from a 0.x release to a 1.x release crosses a change that was flagged as breaking. That change was support for a new API version, `2026-10-21`. It shipped on 2026-10-21 in version 1.0.0, where it was both the only feature and the only breaking change recorded for the release.